Once the Claude API has sent HTTP 200 and begun streaming, a later failure is delivered as an error event within the stream. The event shows the stream's 200 or no status, which explains why SDK branches written for a single status or a single error code's class let it pass. Code recognizes the failure by testing for one of the types documented for HTTP errors, such as `overloaded_error`, in the event's `error.type`.